Anthropic's MCP directory lists recommended MCP servers, the servers that expose tools and resources from third-party services for Claude Code to access. It is one of two starting points that Anthropic named when it announced remote MCP server support in Claude Code on June 18, 2025. The other is the documentation, which Anthropic told users to view in order to get started with the feature.